Task 4 of the initiating-coverage skill in Anthropic's anthropics/financial-services repository is Chart Generation. Its prerequisites are Task 1 (Company Research), Task 2 (Financial Modeling) and Task 3 (Valuation Analysis), plus external data. The task produces 25-35 charts in PNG/JPG format for an equity research initiation report. They are delivered as a .zip file, which the skill names as the task's only deliverable.